A later move to anthropics/skills or to anthropics/claude-plugins-official is possible for the reusable skills that Anthropic's DevRel team shares outside the official plugin marketplace. The first of those GitHub repositories hosts the Agent Skills spec and official example skills, and the second hosts installable plugins. The wording is "may move to one of those repositories later", and it applies to the skills offered as-is in the `skills/` directory of anthropics/claude-code-playground.